Anthropic's MCP connector puts the connection to a remote MCP server (a server that hosts tools) on Anthropic's side, so Claude calls those tools directly from the Messages API. The feature is in beta. A request enables it by passing the flag `mcp-client-2025-11-20` to `client.beta.messages.create(...)`, as in this Python call:

```python
client.beta.messages.create(
    model="claude-opus-5-6", max_tokens=1024,
    betas=["mcp-client-2025-11-20"],
    mcp_servers=[{"type": "url", "url": "https://example/sse", "name": "example-mcp"}],
    tools=[{"type": "mcp_toolset", "mcp_server_name": "example-mcp"}],
    messages=[...],
)
```